**Retention period for local sessions, set by the organization that ran them**

The retention period for captured local session content (Claude Enterprise sessions on users' machines, read through the Compliance API) follows the settings of the organization that ran the session. With nothing configured, Anthropic stores the content for 6 years from capture. A finite custom conversation retention period for chats or for all data takes over from that default in either direction, longer or shorter. HIPAA readiness removes the 6-year default altogether: storage lasts 30 days from capture, or the custom period where that is shorter.